**Confused about caching on Claude message threads. I put `cache_control` on my system prompt and also at the top level. Which one do I resend?**

Resend only the top-level one. In the message threads beta on the Claude API, `system` and `tools` travel on the create request alone, and any `cache_control` breakpoints you placed on them go along once. You can't repeat them, since `system` or `tools` on a continue request returns a 400 error.

The top-level `cache_control`, for example `{"type": "ephemeral"}`, belongs to the fixed fields. It goes on every request of the thread with an identical value, and a different value returns `thread_fingerprint_mismatch`. Expect no caching from it at first on a short chat: nothing is cached until the whole conversation, counted together with `system` and `tools`, reaches the minimum cacheable length.